**Three outcomes for a checked claim**

A draft says "NPS of 71" while the survey says 62. In the Claude Cookbook's Claude Code dynamic workflow for fact-checking an investor update, the agent assigned to such a claim is told to quote the conflicting line, give the correct figure and return "contradicted". Direct support in a document earns "confirmed", backed by a quote of the supporting line, and a claim that no document covers is marked "unverifiable". Exact quotations of the lines relied on are mandatory, and the verdict comes back as structured output. The agents doing this work are the verifiers of the VERIFY stage.